**True or false? Repositories and vaults in Claude Managed Agents (Go SDK)**

Decide on each statement before reading the answer. A session resource is something mounted on a session, and a vault stores MCP server credentials. The Go calls are under `client.Beta`.

**"A session can mount only one GitHub repository."** False. The resources slice may hold several entries:

```go
resources := []anthropic.BetaSessionNewParamsResourceUnion{
    {OfGitHubRepository: &anthropic.BetaManagedAgentsGitHubRepositoryResourceParams{
        URL:                "https://github.com/org/frontend",
        MountPath:          anthropic.String("/workspace/frontend"),
        AuthorizationToken: "ghp_your_github_token",
    }},
    {OfGitHubRepository: &anthropic.BetaManagedAgentsGitHubRepositoryResourceParams{
        URL:                "https://github.com/org/backend",
        MountPath:          anthropic.String("/workspace/backend"),
        AuthorizationToken: "ghp_your_github_token",
    }},
}
```

**"With two repositories, the token is set on each entry."** True. Both elements above carry `AuthorizationToken`, even though the value is identical.

**"The GitHub MCP credential goes in the repository resource."** False. It is kept in a vault, which the session attaches with `VaultIDs: []string{vault.ID}`. The resource holds its URL, mount path and own token.

**"A vault's OAuth credential is stored without reference to a server."** False. `anthropic.BetaManagedAgentsMCPOAuthCreateParams` includes `MCPServerURL`, for instance `"https://mcp.slack.com/mcp"`, next to `AccessToken`, `ExpiresAt` and `Refresh`.

**"Adding and rotating a credential use different methods."** True. `client.Beta.Vaults.Credentials.New` adds one and `client.Beta.Vaults.Credentials.Update` rotates it. The vault itself is created by `client.Beta.Vaults.New` and archived by `client.Beta.Vaults.Archive`.